An orchestrator written with the Anthropic Python SDK holds the environment key so that its containers never have to. It identifies the self-hosted Claude Managed Agents environment, authenticates with that key, receives `work` items and starts a container for each one, keeping the key to itself. The call that does the fetching is `client.beta.environments.work.poller()`:

```python
items = client.beta.environments.work.poller(
    environment_id=os.environ["ANTHROPIC_ENVIRONMENT_ID"],
    environment_key=os.environ["ANTHROPIC_ENVIRONMENT_KEY"],
    auto_stop=False,
)
```

Besides `auto_stop`, its behavior is tuned through `drain`, `block_ms` and `reclaim_older_than_ms`.